# Claude for Outlook: questions from an IT rollout

Claude for Outlook is an Outlook add-in that is generally available on Pro, Max, Team, and Enterprise plans, and also through third-party platforms. It is not available on the Free plan.

**Can the add-in send email by itself?**
It cannot through its own access. `Mail.Send` is not among the permissions it requests, and drafts wait unsent in Outlook's compose or appointment form until the user clicks Send. A connector is different: the Microsoft 365 connector, for one, can send mail, messages, or invites.

**Which interfaces does it use to read mail?**
Office.js supplies the open email or event. Microsoft Graph handles thread retrieval, search, free/busy lookups, move or flag operations, and anything else that spans the mailbox or calendar.

**Where is the Graph access token kept?**
It remains in the browser's MSAL cache and is never sent to Anthropic. The Graph calls themselves run in the browser.

**We use Amazon Bedrock. Which models work?**
On Amazon Bedrock, Vertex AI, Microsoft Foundry, or an LLM gateway, the add-in supports Claude Opus 4.7 and later and Claude Sonnet 5 and later. Earlier generations are unavailable in Outlook on those platforms. Users who sign in with a Claude account and connect directly to Anthropic pick from the model menu, whose contents depend on their plan and their organization's settings.

**Does the Microsoft 365 connector work on those platforms?**
The one that Anthropic hosts isn't supported on a third-party platform.

**Does it work with the other Office apps?**
Context is shared with Claude for Excel, PowerPoint, and Word, so one conversation can cover the open apps. A user can pull numbers from an email into an open Excel model without copying between apps.